Zero data retention (ZDR) and HIPAA readiness arrangements on the Claude API are both subject to the same retention exceptions. With either in place, Anthropic may retain data where the law requires it or where Anthropic's automated trust and safety systems have flagged it. If a chat or session is flagged, Anthropic may retain its inputs and outputs for up to 2 years.